**Test plan: enabling adaptive thinking on Claude Sonnet 4.6**

These cases run against Claude API version `2023-06-01`. The baseline request fragment is:

```json
{
  "model": "claude-sonnet-4-6",
  "max_tokens": 8000,
  "thinking": {"type": "adaptive"}
}
```

| # | Change to baseline | Expected result |
| --- | --- | --- |
| 1 | None | Any thinking blocks hold summary text |
| 2 | `display` set to `"omitted"` | Thinking blocks are empty |
| 3 | `temperature` 0.5 | 400 error |
| 4 | `top_p` 0.96 | Accepted |
| 5 | `top_k` 10 | 400 error |
| 6 | `temperature` 1 plus `top_p` 0.96 | 400 error |
| 7 | Final `assistant` message | Rejected |
| 8 | No `thinking`, with thinking block clearing | 400 error |

**Cases 1–2.** `"summarized"` is the `display` default for Claude Sonnet 4.6, Opus 4.6, Opus 4.5 and Haiku 4.5.

**Cases 3–5.** On those four models, thinking restricts `temperature` to 1 and `top_p` to 0.95–1 and rules out `top_k`. Without thinking, the ranges are 0–1, 0–1 and 0 or more.

**Case 6.** Each value is valid alone, but the two parameters can't share a request, even at their defaults. The same holds on the other three models, Claude 4.7 and later models and Mythos Preview. Where `top_k` is accepted, it can join either one.

**Case 7.** Prefill is refused by Claude 4.6 and later models and Mythos Preview. On other models, such as Haiku 4.5, the API serves the request with thinking off.

**Case 8.** Clearing, set in `context_management`, needs thinking on, and Sonnet 4.6 has it off when the field is absent.